**Q: PR Steward resolved a thread on one of Code Review's optional findings, but there's no commit for it. Bug?**

That's the default behavior. When Code Review leaves an optional finding on your GitHub pull request, PR Steward, the Claude agent that works on pull requests you open, replies to the finding and resolves the thread. Optional findings alone don't lead it to push a commit, so a resolved thread of this kind doesn't mean that the code changed.

This default is an instruction to Claude and describes what PR Steward aims to do when you've given it no instructions. Most defaults can be changed for everyone's pull requests in a repository with a file at `.claude/skills/steward/SKILL.md`.